A scientist's question has to be turned into execution on specialized datasets and tools before it yields results. AI agents that perform this translation, from the semantic space of scientists to the technical space of those datasets and tools, are what one life sciences company says it was able to develop by building with Anthropic's Claude. That company is Manifold.